**Testing the default AGENTS.md fallback in Claude Code**

To check the behaviour in which Claude Code falls back to `AGENTS.md` for a project lacking its own `CLAUDE.md`, the mode called `claude-md-or-agents-md` and set by default, there is a test file named `tests/register.test.ts`. The tests are started through the `claude plugin test` command, pointed at the plugin's folder in the anthropics/claude-code repository:

```
claude plugin test mods/agents-md
```

The folder holds agents-md, the built-in mod that provides `AGENTS.md` support.